**Can I add alert emails to an older self-hosted Claude Managed Agents install, or upgrade just one server to try them?**

Check your release first. Email on self-hosted Claude Managed Agents carries the alerts from risk detection, the feature that emails you when a daily check finds new high-risk sessions and when it pauses an agent. Setting it up requires a release that includes risk detection.

If your installed release lacks the feature, upgrade before you begin the email setup. The prerequisite is to upgrade every server first, so upgrading a single one as a trial doesn't meet it. Once all servers run a release with risk detection, add your SMTP settings, set the password if one is needed, and restart.